A small studio makes a text adventure game narrated by Claude Haiku 5.5 through the Messages API. A freelance developer built the prototype under a personal account, and the studio later loaded players' saved sessions into its own, unrelated account. Every request succeeds, but the reasoning stored with those sessions never reaches the model.

The saved sessions contain thinking blocks, the content blocks that carry the model's reasoning. Thinking blocks from Claude Haiku 5.5 work only in the account that produced them or in an account linked to it. When any other account sends one, the API drops the block before the model receives it. The request still succeeds, without that reasoning, so error logs show nothing.

To keep the reasoning, the studio continues each saved session through the account that generated it, or through an account linked to that one.